Say customer A has 40 queued prompts and customer B has 15, and each has a user profile, the Claude API record that attributes traffic to one end customer. Submitting all 55 together would label every one with the same `uprof_` ID. Submit two Message Batches, one per customer, because the `anthropic-user-profile-id` header sent with a batch applies to all of its requests.